Claude Platform OAuth, which supplies the per-customer access tokens used in Linked billing, is prerelease software that Anthropic classes as a Beta Service. It is provided under your agreement with Anthropic, such as the Commercial Terms of Service, and under the Service Specific Terms. Its endpoints, parameters and behavior can change during the beta, and it might not be suitable for production use.